Each question about removing old tool output from a Claude API conversation maps to a setting. At what threshold should clearing begin? Set `trigger`. How many tool uses should be left afterward? Set `keep`. What is the smallest number of tokens a clearing should remove? Add the optional `clear_at_least`. Which tools should be left out of clearing? List them in `exclude_tools`. All four go in a `clear_tool_uses_20250919` edit, the tool result clearing strategy of context editing, which is in beta under the `context-management-2025-06-27` header.